**"Connect identity" is grayed out in the Claude Tag Google Cloud dialog. What am I missing?**

The button stays disabled until you select the checkbox labeled **The provider's attribute condition requires the subject prefix shown above**. Don't tick it just to get past the dialog. The attribute condition is the rule that decides which tokens your workload identity pool accepts, and the checkbox should be selected only if that condition does one of these:

* pins `assertion.sub` to one or more full subjects under your **Subject prefix**
* at minimum, pins `assertion.sub` to your **Subject prefix**, or pins `attribute.org` to your organization ID if you mapped that attribute

The **Subject prefix** has the form `wimse://identity.anthropic.com/org/<your organization ID>/agent/` and is shown in the same dialog.